**How do you tell the Claude API to stop a batch?**

To call off a Message Batch (a batch of requests run through the Message Batches API) before it finishes, take the batch's ID and place it in the URL of a POST request, followed by `/cancel`. For a batch whose ID is `msgbatch_013Zva2CMHLNnXjNJJKqJ2EF`, the request line reads:

```
POST /v1/messages/batches/msgbatch_013Zva2CMHLNnXjNJJKqJ2EF/cancel
```

That ID fills the string path parameter `message_batch_id`. The operation appears in the beta Claude API reference under the name Cancel a Message Batch.